**Cleaning up a folder that a `WorktreeCreate` hook made on an SSH host**

After an SSH session is archived, someone may want to remove the folder that the host's `WorktreeCreate` hook created. Claude Desktop offered a way from version 19.39161.1, dated December 17, 2026, limited to third-party installs without the Admin Console. The removal was carried out by the host's own `WorktreeRemove` hook, took all of the folder's contents with it, and began only after the person confirmed. The control that started it was the Delete folder button on the archived session.